# Worked Example: Budgeting the Words of an Initiation Report

Suppose an analyst asks for Task 5 (Report Assembly) on Tesla, using the initiating-coverage skill from Anthropic's anthropics/financial-services repository, with Tasks 1-4 already done. The skill's length targets show where much of the text comes from.

**Company research.** Verification first confirms a Task 1 document of 6-8K words. It looks for bios of 3-4 executives at 300-400 words each, which works out to 900-1,600 words, plus a competitive analysis of 5-10 competitors and an assessment of 8-12 risks. Claude is told to copy the Company 101 sections from this document verbatim.

**Analysis with set lengths.** Projection assumptions call for 2,000-3,000 words with product-by-product detail. Scenarios call for 1,500-2,000 words with specific Bull, Base and Bear parameters.

**Subtotal.** These three blocks add up to 9,500-13,000 words. All Task 4 charts and all financial tables from Tasks 2 and 3 are included as well.

**Page plan.** Page 1 is the Investment Summary in INITIATING COVERAGE format, and pages 2-5 cover the investment thesis and risks. Company 101 occupies pages 6-17. Financial analysis and projections run from 18 to 30, valuation analysis from 31 to 40, and appendices from 41 to 50.

**No trimming.** The skill tells Claude to use its full token budget and not to skip or abbreviate anything for length. A line such as "See financial model for details..." is prohibited, and the details must be extracted and included. The same ban covers "This section would include..." and "Charts would be inserted here...". The skill's stated aim is a report indistinguishable from JPMorgan or Goldman Sachs research.